`batch_key` is the argument that carries batch information when an AnnData object is set up for scvi-tools. The scvi-tools skill in Anthropic's bio-research plugin says to specify it for integration, and counts this among its critical requirements. In the skill's example it is passed to `setup_anndata` alongside the layer of raw counts:

```python
scvi.model.SCVI.setup_anndata(adata, layer="counts", batch_key="batch")
```